Hiro is building an internal dashboard that stores Claude responses and spends much of his day in a Ruby console. He has written a helper that copies each response object field by field into a JSON string, and he would like to use modern Ruby syntax with the client.

Version 0.1.0-alpha.1 of the Anthropic Ruby SDK (anthropic-sdk-ruby), released on 2025-04-08, implemented `to_json` for the base model. With an SDK model object in the variable `model`, the helper shrinks to one line:

```ruby
json = model.to_json
```

That alpha release also implemented unions, types whose value can be one of several variants. The client gained support for rightward assignment, Ruby's form that puts the value on the left and its target on the right, and improved `.inspect` output for console debugging.